**Troubleshooting: a custom `fileSuggestion` command in Claude Code gives no results**

*Symptom.* You configured `fileSuggestion`, the Claude Code setting that replaces the built-in `@` file path autocomplete with your own command, but typing `@` and part of a path doesn't show the paths you expect.

*Check the shape.* The value must be an object with two fields. `type` is always `"command"`, and `command` holds the shell command:

```json
{
  "fileSuggestion": {
    "type": "command",
    "command": "~/.claude/file-suggestion.sh"
  }
}
```

*Check how the script takes input.* The typed text arrives on stdin as JSON with a `query` field. You can imitate the call from a terminal:

```bash
echo '{"query": "src/comp"}' | ~/.claude/file-suggestion.sh
```

*Check what it prints.* Claude Code expects file paths on stdout, one per line:

```text
src/components/Button.tsx
src/components/Modal.tsx
src/components/Form.tsx
```

If only the later results of a long list are missing, the limit is the cause: no more than 15 paths are shown.

*Check the timing.* Claude Code gives up waiting after five seconds, so measure how long the test call takes. When Claude Code runs the command, it supplies the environment variables that hooks receive, `CLAUDE_PROJECT_DIR` among them. A script that depends on that variable needs it set in a manual test as well.

*Check the gates.* The key is valid in user, project, local and managed settings, yet a correct entry can still go unused. Under the status line and file suggestion gates, Claude Code either turns the command off or runs only the value from managed settings. It skips your value and shows no warning, so the absence of an error message doesn't prove that your script ran.